**Q: I've spent a week writing a huge checklist of bug types for my discovery prompt. More detail should mean more bugs found, shouldn't it?**

Anthropic found the opposite. In "Using LLMs to secure source code" (May 27, 2026), its guide to working with Claude Opus, Anthropic says frontier models benefit from increasingly simple prompts during discovery, the step where the model looks for vulnerabilities. More prescriptive prompts make discovery worse, because long checklists tend to reduce the model's creativity and yield fewer novel bugs. What Anthropic recommends supplying richly is context the agent can load as needed: the threat model, architecture docs, and results of past scans. An agent that understands your trust boundaries and actual deployment can better identify vulnerabilities specific to your system.